Finding no GitHub accounts to link during Claude Tag setup can mean that the GitHub connector is switched off for your Claude organization. While it is off, the table on the Git providers page in Organization settings offers nothing to link. The sign of this state, and also the remedy, is a button under the table labeled **Enable GitHub integration**, which switches the connector on.